Each common source of spending in a Claude agent has a matching remedy. Context that is sent repeatedly calls for prompt caching. Jobs with no time pressure belong in the Batch API, outside Claude Managed Agents sessions, which have no batch mode. A model that costs more than the task needs calls for trying a lower effort level, Claude Sonnet 5.6 or Claude Haiku 5.5. Not knowing where tokens go calls for monitoring usage patterns. When the volume itself is high, the party to ask about custom pricing is the enterprise sales team.